Whether an application edits Claude's answer before showing it determines how sources are credited for the web search tool on the Claude API. An app that passes the output straight to end users has to include citations pointing to the original source. An app that first reworks the output, or merges it with its own material, should show citations as appropriate after consulting its legal team. The source details come in each `web_search_result_location` citation, which includes `url`, `title` and `cited_text`.